`/employment-legal:policy-drafting` is a command in the employment-legal plugin of Anthropic's Claude for Legal that drafts an employment policy with state supplements. The same plugin includes handbook-updates, a skill that has no slash command. It diffs handbook changes and flags how they affect the state supplements. Like all Claude for Legal output, the policy text is a draft that an attorney reviews.